**How to add a tool to Claude on Amazon Bedrock (Python)**

A tool lets Claude ask your server to run a function when it needs additional information. This procedure follows the Python approach of the Claude with Amazon Bedrock course.

*Before you start.* The course's setup creates a `boto3` client for `bedrock-runtime` and then defines three helper functions: `add_user_message`, `add_assistant_message` and `chat`.

*The five steps.*

1. Write the tool function in plain Python.
2. Create a JSON schema specification for that function.
3. Call Claude and include the schema.
4. Run the tool when Claude requests it.
5. Provide the results back to Claude.

*About step 2.* Every tool function needs a JSON Schema that describes it to Claude. The schema states which arguments the function requires, and it helps Claude work out when the tool is appropriate and how to use it. Write the schema once the function exists, since the function is the thing being described.

You may already have met JSON Schema elsewhere, because the format is not specific to language models. Programmers commonly use it for data validation in many contexts, and plenty of online tools can help generate a schema.

*About steps 4 and 5.* Your server has work to do at both points. When Claude asks for the tool, your code executes the function, and your code then hands the output back so that Claude can use it in its response.